**Once an MCP tunnel in Claude Enterprise is up, the credentials just work forever and there are no caps, right?**

No on both counts. The credentials used by MCP tunnels in Claude Enterprise have set lifetimes, and the feature has maximums that apply to it. Tokens and certificates expire, so plan to track their dates. The tokens you will encounter include setup tokens, used when the `setup` component runs, and connect tokens.

For the actual lifetimes and maximums, consult Anthropic's "Limits and credentials" reference for MCP tunnels in Claude Enterprise, and read it before you size the deployment. The companion "Expiry and renewal" guide is the place to learn how to track when tokens and certificates expire.